When you type an argument after `/model` in Claude Code and press Enter, what runs is the text you typed, unless you first moved to a row with the arrow keys. The same holds for `/effort`, `/mcp`, `/advisor`, `/tui` and `/color`, and for the `/plugin` and `/config` menus. This behavior shipped on December 3, 2026 in version 2.1.335, together with Tab completion for the arguments of those first six commands.